Custom caption styling in the QuickDesign CLI is done in two layers: a preset chosen with `--style <preset>` sets the baseline, and individual flags replace particular fields of it. The example below keeps the `tiktok` preset but swaps in Poppins, a cyan highlight and two words per line.

```bash
quickdesign video subtitle ./final.mp4 \
  --style tiktok \
  --font Poppins \
  --highlight-color cyan \
  --words-per-line 2 \
  -o ./final-custom.mp4 --wait
```

With no styling flags at all, the same command reduces to its simplest form, `quickdesign video subtitle ./final.mp4 -o ./final-subbed.mp4 --wait`.